**`Count: 0` where `Count: 7` was expected after `/clear`**

A Claude Code mod's pane should show its stored count of 7 again after `/clear`. When it draws `Count: 0`, a test searching for `Count: 7` gets `undefined` from `find` and fails at `toBeDefined`. That is the outcome when nothing moves the stored value into `$.state` before the drawing happens. The piece responsible for that copy is the mod's `classic.SessionStart` hook, which this TypeScript test body triggers.

```typescript
on('store.get', () => ({ value: 7 }))
on('classic.SessionStart', () => ({}))
await $.classic.SessionStart({ source: 'clear' })

const ui = await $.ui.mount({
  plugin: 'hello-tabs',
  component: 'Pane',
  requestId: 'hello-tabs',
  surface: 'terminal',
  viewport: { columns: 100, rows: 30 },
  props: {
    title: 'Hello tabs',
    isFocused: true,
    bodyColumns: 60,
    placement: 'inline',
    scroll: { offset: 0, bodyRows: 10 },
    view: {},
  },
})
await ui.press({ key: 'tab-two' })
expect(await ui.find({ type: 'Text', text: 'Count: 7' })).toBeDefined()
```